**I've been asked to write up a monitoring and records plan before our Claude Enterprise launch, and honestly I'm not sure how to structure it. Where do I begin?**

List the three pieces of visibility: conversation content (the Compliance API), operational telemetry (OpenTelemetry export) and retention (how long content is kept). Beside each, note the process at your company it plugs into and the person who owns that process. Wherever you can't name an existing process, flag it before rollout, because you'd be building a review process from scratch and those take the longest to stand up. Complete the brief with your recommended retention window and the policy it matches, your Compliance API recommendation with its named reader, and where telemetry lands.